A Claude Team or Enterprise plan is one unified subscription that spans several surfaces: Claude on the web, Claude in the desktop app, Claude in the mobile apps, and Claude Code in the terminal. Claude Code is the command line tool for delegating coding tasks to Claude models. On older Enterprise plans, it requires a Chat + Claude Code seat or a Premium seat.